**Q: Odd one. I bundled a `system.message` with a call's result, and the agent seemed to follow it without having seen what the script produced. Is that possible?**

Yes, it is. In a Claude Managed Agents (beta) session with async tools, a script makes the call, and the agent later reads the script's output. A `system.message` that you send with the call's result can take effect before the agent reads that output. Sending the two together doesn't guarantee that the output comes first. Write the system message so that it makes sense alone, without assuming that the agent has already seen the test results, logs or other output of the script.